**Odd thing in my logs: right after a tool call, the agent did a `read` on a file path that I never created. Where did that file come from?**

If the tool result was very long, Claude Managed Agents most likely created it. A tool output of more than 100,000 characters (roughly 25,000 tokens) isn't handed to the agent in full. It is automatically saved to a file in the sandbox, and the agent receives a truncated preview together with the file's path.

The built-in `read` tool, which reads files from the local filesystem, is how the agent gets the complete content from that path. This offloading needs no configuration, and it applies to built-in agent tools such as `bash` and `grep` as well as to MCP tools.